**Domain knowledge, agent needs and real-world gaps combined**

Knowledge of the domain comes from the developer. A sense of what an agent requires comes from the Claude instance that helps write the instructions, known as Claude A. Evidence of what is still missing comes from real usage by the Skill-loaded instance, known as Claude B. Bringing these together over repeated revisions, so that observed behavior replaces guesswork, is why iterative Agent Skill development with Claude works.